**What am I supposed to do with `reason_code`? My plan was to print it in the toast our customers see when the agent gets blocked.**

Leave it out of the toast. In Claude Managed Agents, `reason_code` is part of the `evaluation` object on a tool-use event when the `auto` permission policy yields `ask` or `deny`. Values such as `high_risk` and `indeterminate` have two uses: your client branches on them, and you keep them in audit records. They are not text to show end users.

In practice, store the raw code with your record of the call, and use it in code to choose what happens next. A `deny` with `high_risk` and a `deny` with `indeterminate` can take different paths, for instance. If customers need a message, write your own wording. Include a fallback branch for codes you don't recognize.